**I'm new to this. If the tool definitions aren't in the context, how does the agent know what it can do?**

With tool search active in the Claude Agent SDK, the definitions are indeed withheld from the context window, but the agent isn't left blind. It receives a summary of the tools that are available. When a task calls for a capability that isn't loaded yet, the agent runs a search for relevant tools, and by default up to five of the most relevant matches are loaded into context. Core built-in tools such as Bash, Read, and Edit are an exception, because the SDK loads those upfront.